**Q: We use Claude to send support tickets to the right team. Clear tickets go fine, but the odd ones get misrouted. Any prompt-level fix?**

Give Claude examples of those odd tickets. The evaluation set of the Claude Cookbook "Retrieval augmented generation" guide (July 2, 2024, written for Claude 3-era models) states that providing examples of edge cases can improve Claude's performance when routing support tickets. An edge case here is a ticket that does not fit the usual pattern, such as one where the customer implies a request without stating it. Collect a few tickets of the kind that get misrouted and add them to the routing prompt, each with its correct destination.